**Building an agent that runs long workflows. Should I follow the session memory compaction cookbook?**

Probably not as your first stop. The Claude Cookbook's "Session memory compaction" recipe, published in January 2026, concentrates on manual control patterns for conversational applications, where your own code manages the conversation's memory and compaction. For agentic workflows where you want the SDK to handle compaction automatically, the separate "Automatic Context Compaction" recipe is the better match. A rough way to decide: a chat-style app where you want hands-on control points to the session memory recipe, while an agentic workflow with SDK-based automatic compaction points to Automatic Context Compaction.